A chess-coaching site mirrors the list of places where its agent keeps long-term notes. Its sync code raises an alarm for any new entry that the site didn't make itself, and a weekly cleanup waits for a confirmation each time it shelves an old one.

Both assumptions clash with how Claude Managed Agents webhooks (beta) report memory stores. `memory_store.created` has two origins: you created the store, or an Anthropic-operated process cloned one of your existing stores. An unfamiliar `data.id` can therefore be a clone, and the handler should fetch the store by that ID before reacting.

`memory_store.archived` fires when a store is archived. Archiving a store that is already archived emits nothing, so a cleanup job that repeats the action will wait for an event that never comes.